**One "no" rules out the biggest Claude build**

A person approving each refund makes a wrong step catchable, and tests or a rollback can serve the same purpose. Recoverability is one of three conditions. The others are that a better result justifies the extra cost and wait, and that Claude handles this kind of task well. Failing any one keeps the feature at a single request or a code-ordered workflow. A support team in that position runs the workflow on tickets with listable steps and hands the remainder to a person. Meeting all three is the requirement for an agent, where Claude picks its own steps.